**Keeping an AWS workload's Claude API credentials refreshed**

Long-running services on Lambda, EC2, ECS or EKS need a new identity token whenever their federated Claude API credentials refresh. With Workload Identity Federation, the Anthropic SDK repeats the STS call on every refresh, provided that its federation credentials option takes a token provider. The call being repeated asks AWS for an OIDC token whose audience is `https://api.anthropic.com`, and its result goes into the SDK's federation credentials. That STS API is `GetWebIdentityToken`.